At month end, a freelance bookkeeper named Dev faces the same sequence for his dental-clinic client: label each transaction, tie payments to the right paperwork, check the balances against what the bank shows, and send the owner a summary of how the clinic did. He wants to know how much of that an assistant could cover.

The Intuit QuickBooks plugin in Claude covers four kinds of work, according to Anthropic's Claude changelog. Users can categorize QuickBooks transactions, match them to invoices and bills, reconcile accounts against bank statements, and pull profit and loss or cash flow. Dev's list lines up with these: categorizing handles the labels, matching ties transactions to invoices and bills, reconciling compares the accounts with the bank statements, and profit and loss or cash flow supplies the owner's numbers. He adds Intuit QuickBooks from Plugins in Claude, where it is available on all plans in the US.